Adding a dynamic value to a system prompt, shipping a history-rewriting feature, or letting a tool list become nondeterministic can each turn a working cache on the Claude API into one that misses on all requests. Months may pass before anyone notices, since the requests still succeed. This is the usual way Claude prompt caching breaks: the original setup was fine, and a subsequent edit to prompt-building code introduced a regression.